**Who gets to read a private Flipsnack collection, and can I manage that from Claude?**

A private flipbook collection in Flipsnack has a list of allowed readers, and the Flipsnack connector for Claude lets you control access through that list. You can view the list to see who is on it, or you can replace it. The connector's tools include `collection_get_permissions` and `collection_set_permissions`. Replacing a collection's reader permissions is one of the actions marked as destructive, so, according to the connector's listing in the Claude marketplace, Claude asks before running it.